**Q: Promptfoo gave me "python: command not found" on the Text-to-SQL cookbook evals. I assume it simply calls `python` from my shell and can't find one?**

That's correct. By default, promptfoo runs `python` in your shell, and the "python: command not found" error appears when a python binary is not present. The evaluation README for the Text-to-SQL with Claude cookbook, in Anthropic's claude-cookbooks GitHub repository, tells you to make sure that `python` points to the appropriate executable. If you would rather have promptfoo use a different binary than the default, set the `PROMPTFOO_PYTHON` environment variable to a path such as `/path/to/python3.11` or to an executable in your PATH such as `python3.11`.